After Python code sets a group's access to an organization-owned plugin in Claude Enterprise, the object that comes back has no `id` field. The plugin ID and the target together identify it, as this response shows:

```json
{
  "type": "plugin_installation_setting",
  "plugin_id": "plugin_01Hq3vX8kZcN2mB7pR4tY9wL",
  "target": { "type": "rbac_group", "rbac_group_id": "rbac_group_01F3xQqQzXyWvUtSrQpOnMlK" },
  "installation_preference": "available",
  "created_at": "2026-09-02T10:00:00Z",
  "updated_at": "2026-09-02T10:00:00Z"
}
```

The Plugins API call behind it takes the group ID positionally and needs the `write:plugins` scope. It is the SDK's `installation_settings.update`:

```python
setting = client.organization.plugins.installation_settings.update(
    "rbac_group_01F3xQqQzXyWvUtSrQpOnMlK",
    plugin_id="plugin_01Hq3vX8kZcN2mB7pR4tY9wL",
    installation_preference="available",
)
```